The workspace resource in Claude Tag's Terraform support, `anthropic_beta_claude_tag_slack_workspace`, leaves the Slack workspace's settings in place when destroyed; Terraform just stops managing them. Clearing them takes an earlier apply with an empty object:

```hcl
settings = {}
```

That clears `enabled`, `instructions`, `model`, `environment_id` and `guest_policy`, and the stored values can't be recovered. Expect two side effects. Claude may turn on or off across the whole workspace, and the apply fails if the workspace stores a restricted runner pool. The Claude Tag API is in beta for Claude Enterprise organizations only.